**Replacing an access token, and what a leak changes**

You may need a new access token for a customer who is actively linked through Claude Platform OAuth (beta) Linked billing and whose connection carries no refresh token. Normally you leave the connection in place and send the customer through approval once more, keeping the `scope` unchanged. A leaked access token calls for a different order. A second approval leaves that token unrevoked, so the step that must come before it is unlinking the customer.